**Q: Oops, I closed the dialog before copying the webhook token for our GitLab plugin marketplace. Surely I can view it again somewhere in claude.ai's Organization settings?**

You can't view it again: Claude shows the GitLab webhook token for a synced plugin marketplace only once. The way to recover is to replace the webhook, which gives you a new token. The old token stops working, so a webhook in GitLab that still carries it has to be swapped out too.

In short, open the marketplace from **Marketplaces** in **Organization settings**, remove the webhook and enable it again, then delete the old webhook in your GitLab project's **Settings > Webhooks** and add one with the new URL and token. Copy the token before closing the dialog. GitLab configurations are in public beta.